**Q: How many tools does the Baremetrics plugin for Claude have? Full list, please.**

It has 17 tools, all giving read-only access to Baremetrics SaaS analytics. In the order that the Claude marketplace listing gives them, they are:

- `get_account`
- `list_sources`
- `get_metrics_summary`
- `get_metric`
- `get_metric_customers`
- `get_metric_plans`
- `get_cohorts`
- `list_customers`
- `get_customer`
- `list_customer_events`
- `list_subscriptions`
- `get_subscription`
- `list_plans`
- `get_plan`
- `list_charges`
- `get_charge`
- `list_events`

Every name begins with either `get_` or `list_`. Ten of the Baremetrics tools start with `get_`, and the other seven start with `list_`.